**We've collected some stale webhook endpoints in our organization. What Rust SDK calls let me enumerate them and remove the old ones?**

Two beta methods on `client.beta().organization().webhooks()` in the Anthropic Rust SDK cover this cleanup. Start with `list(WebhookListParams)`, which sends `GET /v1/organizations/webhooks` and resolves to `Page<BetaOrganizationWebhookEndpoint>` when awaited.

For each endpoint you no longer want, call `delete(WebhookDeleteParams)`. It sends `DELETE /v1/organizations/webhooks/{webhook_endpoint_id}`, addressing a single endpoint by its ID. The value that comes back is a `BetaDeletedOrganizationWebhookEndpoint`, which is a different type from the `BetaOrganizationWebhookEndpoint` items in the list.